Lin, a systems administrator at a logistics company, needs one attachment from a Claude chat and has no wish to write a program for a single download. She has a terminal, the file's ID and a Compliance API key.

One curl command against the Claude Compliance API does the job. The endpoint `GET /v1/compliance/apps/chats/files/{claude_file_id}/content` returns the binary content of a file referenced in chat messages. Lin sets the shell variable `CLAUDE_FILE_ID` to the file's tagged ID, which looks like `claude_file_abc123`, and `ANTHROPIC_COMPLIANCE_API_KEY` to her key. Then she runs:

```bash
curl https://api.anthropic.com/v1/compliance/apps/chats/files/$CLAUDE_FILE_ID/content \
    -H 'anthropic-version: 2026-10-21' \
    -H "Authorization: Bearer $ANTHROPIC_COMPLIANCE_API_KEY"
```

The key travels as a bearer token in the `Authorization` header, and the `anthropic-version` header is set to `2026-10-21`.